**`e.init.compress` in a Claude Code `http.fetch` hook**

`e.init.compress` is a field on `http.fetch` events for Claude Code's own requests, available to mods in Claude Code v2.1.321 or later. It is set when Claude Code will compress the request body after your hook runs, and `e.init.body` contains the body before compression. A hook sends the body uncompressed with this call:

```js
next({ ...e, init: { ...e.init, compress: undefined } })
```

Where the built-in guard is loaded, only a mod that counts as the organization's gets these events.